# Code review: a WSL setup script for Claude Code

A teammate proposed this script for installing Claude Code with npm inside WSL (Windows Subsystem for Linux), after npm reported a platform mismatch and Windows Node paths kept taking priority over the Linux ones even with nvm loaded:

```bash
sudo npm install -g @anthropic-ai/claude-code@latest --force --omit=optional
# Manual step: set appendWindowsPath = false
```

**Comment 1: the mismatch fix is incomplete.** `--force` is the second half. `npm config set os linux` has to come first, and `sudo` should not be used.

**Comment 2: drop `--omit=optional`.** Claude Code's native binary is delivered only as an optional dependency, with no JavaScript fallback, so this flag blocks its download. Running the package's `install.cjs` afterwards won't help, because there is no binary to place. The same applies to `--no-optional` in pnpm, `--ignore-optional` in yarn and `optional=false` in `.npmrc`.

**Comment 3: remove the manual step.** With `appendWindowsPath = false`, WSL can no longer call Windows executables. Prepend the Linux Node path instead. Please don't replace the step with uninstalling Node.js from Windows, which people may use for Windows development.

Revised version:

```bash
export PATH="$HOME/.nvm/versions/node/$(node -v)/bin:$PATH"
npm config set os linux
npm install -g @anthropic-ai/claude-code@latest --force
```

On npm 12 this still leaves the postinstall step skipped by default, so those machines need the step allowed or the native installer.

**Comment 4: handle permission errors without `sudo`.** For an earlier npm install that hits npm-specific permission errors, the fix is to switch to the native installer, to which these WSL npm problems don't apply:

```bash
curl -fsSL https://claude.ai/install.sh | bash
```

Should that installer fail on permissions too, the target directory may not be writable.